**`mcp__{server_key}__{tool_name}`**

`mcp__{server_key}__{tool_name}` is the naming pattern for MCP (Model Context Protocol) tools in the Python Claude Agent SDK. The `server_key` part is the dict key used in `mcp_servers={...}`; the server's internal name plays no role in it.

```
mcp__{server_key}__{tool_name}
```

When the model tries to call a tool that was not registered, the result is "Error: Tool 'mcp__X__Y' not found". Usually the name in `allowed_tools` does not match the MCP server key.